`@anthropic-ai/claude-agent-sdk-darwin-arm64` is one of the platform packages of the TypeScript Agent SDK; this one serves macOS on Apple Silicon. A platform package holds a native Claude Code binary and is declared as an optional dependency of `@anthropic-ai/claude-agent-sdk`. Because the binary for your platform arrives with the SDK, most installs need no separate Claude Code install. The exception is a package manager that skips optional dependencies, which leaves the SDK without its bundled binary.